**Q: Contract summaries from my Claude prompt come out differently from run to run. One prompt finds the clauses, rates them and writes a memo. Which technique should I reach for?**

Prompt chaining is the technique for a complex task whose output has to stay consistent. You retire the one large prompt and write several prompts in its place, each responsible for one smaller, consistent subtask.

Your job already divides into three parts:

1. A prompt that finds the relevant clauses.
2. A prompt that rates them.
3. A prompt that writes the memo.

With that split, no prompt asks Claude to juggle more than a single subtask. Covering one subtask per prompt is what reduces inconsistency errors, and it is meant for workflows that run at scale.